# Worked example: one quarterly report, from URL to Haiku sub-agent

Follow `FY23_Q1_Consolidated_Financial_Statements.pdf` through the Python code of the Claude Cookbook recipe "Using Haiku as a sub-agent", where a sub-agent is a Claude Haiku 5.5 call that extracts data from one Apple earnings PDF.

**Download.** The Q1 URL is one of four in `pdf_urls`, and all four are fetched concurrently:

```python
with ThreadPoolExecutor() as executor:
    pdf_paths = list(executor.map(download_pdf, pdf_urls, [folder] * len(pdf_urls)))
pdf_paths = [path for path in pdf_paths if path is not None]
```

Inside `download_pdf`, the request is `requests.get(url, timeout=60)`. A 200 status saves the file in `folder` and returns its path. Any other status yields `None`, which the filter removes, so Q1 would drop out of `pdf_paths`.

**Render.** The saved path goes to `pdf_to_base64_pngs(pdf_path, quality=75, max_size=(1024, 1024))`. PyMuPDF, imported as `fitz`, opens it with `doc = fitz.open(pdf_path)`, and each page becomes a PIL image:

```python
page = doc.load_page(page_num)
pix = page.get_pixmap(matrix=fitz.Matrix(300 / 72, 300 / 72))
image = Image.frombytes("RGB", [pix.width, pix.height], pix.samples)
```

**Shrink and encode.** When either dimension exceeds `max_size`, `image.thumbnail(max_size, Image.Resampling.LANCZOS)` reduces the image. It is then saved in PNG format into `image_data = io.BytesIO()`, and `base64.b64encode(image_data.getvalue()).decode("utf-8")` produces a string. The returned list has as many strings as the PDF has pages.

**Extract.** The page images are passed to Claude Haiku 5.5 with a prompt written by Claude Opus 5.5. Suppose the prompt asks for foreign currency impacts and the Q1 file says nothing about them. The recipe's sample prompt covers that case: it limits the sub-agent to information stated in its own document, forbids estimates and outside knowledge, and instructs it to write "Not reported in this document."